**Worked example: estimating a baseline for a multi-turn Claude API assistant**

A team runs a chat assistant on the Claude API and wants a baseline cost per task. They have no credential for the Usage and Cost Analytics API and have declined to pay for a baseline run, so the figure has to be estimated from the code and labeled as an estimate.

They begin with sizes. The system prompt and the files attached to requests go through `count_tokens`, which reports how many tokens the content holds and does not run inference.

Next come prices. One engineer recalls a per-token rate, but recollection is not accepted for any model. The team fetches Anthropic's Pricing page for rates and multipliers, and the Cost Optimization page for measured expectations, and records when each was fetched.

Multiplying tokens by rates gives a cost for one request, which they scale to a month of traffic. As a sanity check they set the result beside the monthly bill shown in the Console. The bill is higher. The likeliest explanation for such a gap is that the estimate covered one turn while real conversations accumulate history over many turns. The team redoes the estimate with that growth included.

The finding puts a new idea on the shortlist: editing old conversation history to shrink input. Before proposing a diff, they fetch Anthropic's Preserved thinking page, which governs which history edits are valid. It lists the models that run the preserved thinking check and describes the consequence of a failed check for each.